The `access_type` field is set to `application` when a platform creates a user profile for a customer who applies to Anthropic for Enterprise Frontier Safeguards (EFS) and doesn't have a profile yet. In the Claude API's Java and PHP SDKs the field is `accessType`, in C# and Go it is `AccessType`, and the CLI flag is `--access-type`. A customer who serves Claude to their own customers needs two user profiles.